**`ZOOM_WEBHOOK_SECRET` and `WEBHOOK_SECRET_TOKEN`**

`ZOOM_WEBHOOK_SECRET` and `WEBHOOK_SECRET_TOKEN` are alternative names for one `.env` setting in a Zoom Phone integration, used for webhook signature verification. The Zoom Phone environment variable reference in the partner-built Zoom plugin for Claude lists them in a single row joined by "or" and rates the setting as recommended. The value is found at Zoom Marketplace -> Features -> Event Subscriptions -> Secret Token.

```
ZOOM_WEBHOOK_SECRET=
# or
WEBHOOK_SECRET_TOKEN=
```